A sports-statistics chatbot streams answers from Claude Opus 5.6 and flashes a "Connection lost" warning whenever nothing arrives for a couple of seconds. The warning keeps appearing just before the short notes that precede each stats lookup, and then the stream carries on.

That gap is normal. The notes are progress updates, written between tool calls for the person watching, and in a stream a pause of several seconds can come before one. The chatbot's warning threshold should allow for a wait of that length instead of treating it as a failure, and the previous status line can stay on screen until the new one arrives.

Each update is its own thinking block, placed right before the tool call that it introduces. The text appears on the Messages API, in beta, when `thinking.display` is `"updates"` and the request sends `thinking-display-updates-2026-08-18`.